**`platform_skill_version_created` and `platform_skill_version_deleted`**

These two activity types in the Claude Compliance API feed (`GET /v1/compliance/activities`) each correspond to a skill version endpoint. `platform_skill_version_created` is logged when a skill version is created via `POST /v1/skills/{skill_id}/versions`. `platform_skill_version_deleted` is logged when a skill version is deleted via `DELETE /v1/skills/{skill_id}/versions/{version}`. Both carry `skill_id` and `version` as strings, where `version` is the version number of the created or deleted version.